**Auto mode and MCP browser actions**

Auto mode in Claude Code has a safety check, and version 2.1.340 changed how that check applies to MCP servers. When the check flags a browser or simulator action coming from an MCP server, auto mode blocks it. Playwright clicks are the example the changelog gives. The block holds even if a rule allows the action.